# Reading a client definition line by line in the `anthropic` Python SDK 1.x

The snippet below builds a client with a custom timeout, a proxy and one transport-level retry.

```python
import httpx2 as httpx
from anthropic import Anthropic, DefaultHttpxClient

client = Anthropic(
    timeout=httpx.Timeout(60.0, connect=5.0),
    http_client=DefaultHttpxClient(proxy="http://proxy.example", transport=httpx.HTTPTransport(retries=1)),
)
```

**The first import** is the only line that differs from the 0.x form, which read `import httpx`. SDK 1.x sends its requests through `httpx2`, a maintained fork whose classes and behaviour match those of `httpx`, so the alias lets every later `httpx.` reference stay as written. Aliasing suits a module that uses `httpx` solely for the SDK. A module that also calls other services with `httpx` imports the two libraries side by side and switches only the objects bound for the SDK.

**`DefaultHttpxClient`** comes from the `anthropic` package. It is one of four re-exports that are already `httpx2`-based and unchanged in 1.x; the others are `anthropic.Timeout`, `anthropic.DefaultAsyncHttpxClient` and `anthropic.DefaultAioHttpClient`.

**`httpx.Timeout(...)`** could be replaced with `anthropic.Timeout`. Re-exports are preferred when they remove the need for an HTTP import. Here `HTTPTransport` still requires the import, so the alias remains. A client that set only a timeout object and a proxy URL could drop it.

**What is absent** matters too. Only `httpx` objects going into the SDK or coming out of it are affected by the upgrade. This client involves none and needs no HTTP-related edit:

```python
client = Anthropic(timeout=30.0, max_retries=3)
```